Dana is a freelance social media consultant. One client has added her to its workspace in Ordinal, a social media platform for business-to-business teams, and another client has not. Before connecting Claude, she asks which of the two it would be able to touch and whose login it would use.

The Ordinal connector's listing in the Claude marketplace answers both questions. Claude signs in through the user's own Ordinal account, and it only acts on workspaces that the user already has access to in Ordinal.

So with Dana's account, Claude can work in the first client's workspace, because she has access there. It does not act on the second client's workspace, since her Ordinal account has no access to it.